**Decision Guide: Does the Embat Plugin Fit the Task?**

The Embat plugin appears in the Claude marketplace (claude.com/marketplace/plugins/embat), where it is offered for asking Embat about cash, debt, payments, and accounting while working in Claude. Four questions help match a task to what the listing describes.

**Is the topic covered?** The listing names cash, debt, treasury forecasts, accounting, PSP reconciliations, payments, and intercompany positions. A question in one of these areas can be put in plain language, and the listing says the answer uses the user's real numbers from Embat.

**Is the task to look something up or to change something?** Looking up fits. The listing calls Embat's TellMe read-only, so a task such as asking about payments matches the description, while a task that requires altering records does not.

**Can the person asking already see the data?** TellMe inherits existing permissions, the listing states, and for that reason each reply is scoped to what the user can already see. If intercompany positions fall outside a user's permissions, the described scoping leaves them outside that user's replies as well.

**Is the work happening in a Claude conversation?** The listing pitches the plugin as making a treasury management system a native part of an AI workflow "without leaving the conversation." That aim suits a user who is working in Claude and wants a treasury forecast or a debt figure there.

A task fits the listed description when its topic is covered, it only reads data, and the data is within the user's permissions.